Four verdicts can end a Privacy Impact Assessment written from the fallback template: APPROVED, APPROVED WITH CONDITIONS, CHANGES REQUIRED or NOT APPROVED. Under the verdict comes a checklist of any conditions to be met before launch, then a line for the signer's name and the date. This is section 7, Recommendation, of the default template in pia-generation, a skill in Anthropic's privacy-legal plugin from the claude-for-legal GitHub repository.